**Q: We run OpenTelemetry. How do I register a destination for my organization in the Claude API, and how do I see which ones already exist?**

Both operations use the same path. Create a Telemetry Destination registers an OpenTelemetry destination for the organization:

```
POST /v1/organizations/telemetry_destinations
```

List Telemetry Destinations returns the organization's destinations, newest first:

```
GET /v1/organizations/telemetry_destinations
```

The list call can optionally be narrowed to only those destinations that cover given workspaces, which answers questions such as which destinations cover a particular workspace. Without that option, it lists the organization's destinations with the most recently created at the top.